**Q: Our dependency scanner flags GHSA-5474-4w2j-mq4c and some hono advisories under an old Claude Agent SDK for TypeScript install. Which release dealt with those?**

Version 0.2.101 did. That release of the Claude Agent SDK for TypeScript was a security update that bumped two dependencies: `@anthropic-ai/sdk` went to `^0.81.0`, and `@modelcontextprotocol/sdk` went to `^1.29.0`. The bumps were made to resolve GHSA-5474-4w2j-mq4c and transitive hono advisories, that is, advisories reaching the SDK indirectly through its dependencies.

If you upgrade much further, note that the dependency setup changed again. Version 0.2.141 aligned `@anthropic-ai/sdk` to `^0.93.0`, and 0.3.143 turned both packages into `peerDependencies` instead of `dependencies`.